**Labeling a compatibility table for an MCP gateway**

Hana maintains a compatibility table for her company's Model Context Protocol (MCP) gateway. Over time the status column has collected home-made labels such as "stable", "legacy-ish" and "half gone", and some rows carry two labels at once.

The MCP feature lifecycle policy gives her a fixed vocabulary. A feature of the MCP specification is in exactly one of three states: Active, Deprecated, or Removed. No feature holds two states, so every row in her table takes a single value.

Active is the state of a feature that is part of the Current specification revision, and implementers build it according to its normative requirements. For each row that Hana marks Active, her gateway should follow what the specification requires of that feature. The Deprecated registry lists every feature that is Deprecated or Removed, which helps her fill in the remaining rows.